A moving company's estimate bot queues refused Claude requests and retries them on a second model. Now and then a retry comes back as HTTP 400 with no answer. The retry passes the refusal's token as an ordinary string, and the developer suspects a bug in the API.

This is the default behavior of fallback credit, the Messages API beta (`fallback-credit-2026-07-01`) for cheaper retries after a refusal. When `fallback_credit_token` is a plain string and the token fails, the retry returns a 400 error.

Check the conditions first: the retry should go to a permitted fallback model within 5 minutes and repeat the prompt, tools, and thinking blocks exactly. The bot's own code can catch the 400 and step down through simpler retries, taking care not to run server tools twice. Alternatively, sending `{"token": token, "mode": "best_effort"}` in place of the string gets the answer at the normal price.